**Pre-release test checklist for a Claude Code `policyHelper` executable**

Claude Code uses the JSON that a `policyHelper` prints as the session's managed settings. A failed startup run blocks interactive sessions, `claude -p`, Agent SDK sessions, background sessions and most subcommands, so test these points before deployment.

**Invocation**
- The helper works with no arguments, since Claude Code passes none.
- It can rely on `CLAUDE_CODE_VERSION`, which Claude Code sets in its environment.

**Output**
- Stdout holds a single JSON object, the envelope that Claude Code reads.
- Neither stdout nor stderr exceeds 1 MiB.
- The `managedSettings` object has no schema violation that Claude Code can't repair.

**File and timing**
- `path` follows the path rules, with no `.` or `..` segments.
- A regular, executable file is at that path.
- The location responds quickly. The file check shares the `timeoutMs` budget, which an unresponsive network mount can use up.
- The helper finishes within `timeoutMs` (default `10000`) and exits `0`.

**Outages**
- With its backing service unreachable, the helper serves from its own cache and exits `0` if sessions must keep starting. Claude Code's refusal to start after a failed run is deliberate.

**Diagnostics**
- Error messages go to stderr. After a non-zero exit, Claude Code includes stderr in the printed reason and falls back to stdout when stderr is empty.
- Nobody depends on helper output to explain a timeout, because that reason names only the `timeoutMs` limit.
- A run with `--debug` shows the helper's stderr in the debug log, where Claude Code writes it for every run.